The generation prompt in the plugin-dev AI-Assisted Agent Generation Template is the message that asks Claude for a Claude Code plugin agent configuration. It is sent with the agent-creation-system-prompt loaded, and the author replaces `[YOUR DESCRIPTION]` with the agent's requirements. The prompt has two parts, a request and an instruction about the format of the reply:

```
Create an agent configuration based on this request: "[YOUR DESCRIPTION]"

Return ONLY the JSON object, no other text.
```